**When an automated plugin delete should stand down**

One version from an unknown uploader is enough to cancel a scripted delete in Claude Enterprise. A plugin can hold versions contributed by other people, and the Plugins API erases those along with the plugin. The script may proceed only when every version was uploaded by an `api_actor` using an `api_key_id` that the pipeline owns; a `null` uploader counts as a failure. Checking the first page alone is not sufficient. Go through every page of `GET /v1/organizations/plugins/{plugin_id}/versions` and inspect `created_by` on each item.